**Enabling OAuth installation in a Rivet Team Chat app**

OAuth installation support in the Zoom plugin's Rivet starter example, from Anthropic's knowledge-work-plugins repository, depends on two environment variables. `RIVET_REDIRECT_URI` supplies the value of `redirectUri`, and `RIVET_STATE_STORE_SECRET` supplies the value of `stateStore`. Both fields are nested in one object handed to `new TeamChatClient({...})`, Rivet's Zoom Team Chat client, and that object is named `installerOptions`.

```javascript
const teamchatClient = new TeamChatClient({
  clientId: process.env.RIVET_CLIENT_ID,
  clientSecret: process.env.RIVET_CLIENT_SECRET,
  webhooksSecretToken: process.env.RIVET_WEBHOOK_SECRET_TOKEN,
  installerOptions: {
    redirectUri: process.env.RIVET_REDIRECT_URI,
    stateStore: process.env.RIVET_STATE_STORE_SECRET,
  },
  port: Number(process.env.RIVET_PORT || 8080),
});
```